The `/hookify` command file of Anthropic's hookify plugin for Claude Code gives two fixes for a rule whose blocking seems too strict. One is to change `action: block` to `action: warn` in the rule file, so that the message is shown but the operation is allowed. The other is to adjust the pattern to be more specific. Either change takes effect on the next tool use.